**Briefing: the three paths to a commerce agent**

The reference shopping and merchant agents in anthropics/commerce-agents run on three paths: the Messages API runtime, the Agent SDK toolset and the MCP server. All of them send tool calls to the same `execute` method on the role's executor, the class that carries out the calls. These notes cover what an implementer should know about working across them.

**Skills.** A skill is a multi-step procedure loaded on demand. The static prompt holds just the index, `SkillRegistry.index_block`, which is sorted by name, and `load_skill` returns a single body. The same directories serve the Agent SDK: `ensure_project_skills` links them into `.claude/skills/`, and `SKILL_TOOL_ADAPTER` directs the model to the SDK's `Skill` tool. Both are in `commerce_common/agent_sdk.py`. In the hosted manifests, `agent.yaml` lists the directories under `skills[]`.

**Absent systems.** When a business does not have a system at all, an `enable_*` switch on the role's config is turned off. All three paths lose that system's tools (`absent_tools()`) and prompt lines, and the executor refuses the names. Skills that depend on it are parked under `skills/_staged/`, and the prompt bytes are then fixed for the deployment.

**Custom executors.** A deployment that needs its own `domain_error` mapping or result wording writes a subclass of the role's executor. It supplies the subclass through `executor_class=`, which exists on `ShoppingAgent` and `MerchantAgent`, on the SDK toolsets and on the MCP servers' `build_server`.

**Round limit.** `commerce_common/config.py` holds `max_tool_iterations`. After that many rounds of tool calls, the runtime forces one round in which no tools are used.